**`delivery_health.traces` and allocation savings in Anthropic C# SDK 13.20.0**

`delivery_health.traces` was added to beta telemetry destinations in version 13.20.0 of the Anthropic C# SDK, dated 2026-12-10. The release also carried two performance improvements in the client. It allocated less when deserializing models, and it allocated less when streaming on .NET Framework. The streaming improvement was reported for .NET Framework specifically.